Lena runs her company's Claude apps gateway on GKE and has been mounting a downloaded key file into the pods so that they can call Google Cloud's Agent Platform. She would like to drop the file.

A `vertex` upstream, the `gateway.yaml` entry for Google Cloud's Agent Platform, can take its credentials from the platform when `auth` is empty. On GKE this works through Workload Identity. Lena binds a GCP service account to the gateway's Kubernetes service account (KSA) and annotates the KSA:

```yaml
iam.gke.io/gcp-service-account: claude-gateway@<proj>.iam.gserviceaccount.com
```

She then writes `auth: {}` on the upstream, and the gateway picks up that identity.

Her colleague hosts a second gateway on Cloud Run. There, and on GCE, the step is to set the service's service account to one that holds `roles/aiplatform.user`. The same `auth: {}` finds it.